**`HTTP_PROXY` and `HTTPS_PROXY` for installing Claude Code**

`HTTP_PROXY` and `HTTPS_PROXY` are the environment variables to set before installing Claude Code from behind a corporate proxy. Give both of them your proxy's address, which your IT team can provide or your browser's proxy settings can show. This macOS/Linux example sets the pair first and then runs the installer through the proxy:

```bash
export HTTP_PROXY=http://proxy.example.com:8080
export HTTPS_PROXY=http://proxy.example.com:8080
curl -fsSL https://claude.ai/install.sh | bash
```